**Comparison: the 5-day and 3-day close calendars**

Two month-end schedules appear in the close-management skill of the finance plugin in Anthropic's knowledge-work-plugins repository: a typical 5-day calendar and an accelerated 3-day target for organizations that want a faster close. In both, T+1 is the first business day after month-end. The skill is workflow assistance rather than financial advice, and qualified financial professionals should review close activities.

| Activity | 5-day | 3-day |
|---|---|---|
| Subledger reconciliations | T+2 | T+1 |
| Intercompany reconciliation | T+3 | T+1 |
| Preliminary trial balance | T+3 | T+1 |
| Balance sheet reconciliations | T+3 | T+2 |
| Tax provision | T+4 | T+2 |
| Draft financial statements | T+4 | T+2 |
| Management review | T+4 | T+2 |
| Final adjustments and hard close | T+5 | T+3 |
| Reporting package and forecast update | T+5 | T+3 |

On the accelerated schedule, T+1 also requires that all journal entries, automated and manual, are posted and that the bank reconciliation is done. Its T+2 adds consolidation and flux (variance) analysis.

The 5-day calendar splits flux work in two. Preliminary flux falls on T+3 together with eliminations, and detailed flux analysis falls on T+4 together with the equity roll-forward. Its T+5 also names the period lock and the retrospective.

Only the 5-day calendar assigns responsible roles. The accounting team and consolidation own T+3. Tax, the controller and FP&A (financial planning and analysis) own T+4, while T+5 belongs to the controller, FP&A and finance leadership.